`file_path` in the Claude Office add-in's `access_policies` matches the open document's path or URL as Office reports it. Only three normalizations apply: ASCII letters are case-folded, `\` and `/` are the same separator in Windows paths, and a `file:` URL is read as the path it names. Prefixes should end with a separator, since `//fileserver/restricted` also matches `//fileserver/restricted-archive/`. Mapped drive letters, DFS namespaces and other server names aren't resolved, so each spelling needs its own identifier. SharePoint and OneDrive prefixes must be percent-encoded (`%20` for a space), and non-ASCII characters must match exactly.